**Commercial Counsel plugin: customer by default**

The Commercial Counsel plugin (`commercial-legal`) in Anthropic's claude-for-legal repository assumes, in most reviews, that the user is the customer, the party buying from a vendor. A user who is the vendor on a given contract should flag it. The review then flips the playbook polarity, so that the team's contract positions are applied from the vendor's side of the deal.